Two signs show that Inference hooks (Claude Enterprise) are blocking files: a claude.ai chat refuses an upload that your rules deny, and the deny appears in your AI security server's records. Run this test of the beta file checks about a minute after enforcement starts, with something other than a plain text or code file, since those might not be checked. Should the upload succeed, go through **Who is inspected**, **Requests inspected (%)**, **Mode**, **Enforce verdicts**, the rules themselves, and **Recent errors**.